**What the effective-settings endpoint adds to the directory**

The effective-settings endpoint rounds out the Claude Compliance API's directory endpoints. Those endpoints list organizations, users, roles, and groups, while this one reports, for a single organization, the settings actually in force. Its response spans three areas: data privacy, security, and capabilities. Calling it takes a Compliance Access Key with the `read:compliance_org_data` scope.